**Q: How far off have cost projections actually been in Claude model × effort searches, and which way do they miss?**

Measured cases missed in both directions. On the high side, one candidate was projected from the token profile of the incumbent (the current passing cell), which ran at higher effort. That read 2.8× too high. Overstatement of this kind is roughly the effort ratio, and redoing the projection with an effort-matched profile reversed the verdict to cheaper than the incumbent. On the low side, early projections in one program ran about 2× optimistic. Optimistic projections under-prune, leaving cells in the search that should have been set aside. Project each cell from the tier's token prices times a profile measured at that cell's own effort, never from priors alone, and re-measure on your own eval.